The lead-triage skill in Anthropic's small-business plugin sorts leads in descending order of composite score and adapts the list size to volume. With 10 or fewer leads it shows all of them, with 11–30 it shows the top 5, and with more than 30 it shows the top 8. Each entry gives name, company, score, a one-paragraph talking point and a last activity summary. If a lead's engagement signals are all more than 30 days old, the skill flags it: "Engagement signals are stale — approach as cold outreach."